**A teammate quoted Anthropic's benchmark costs for Claude in a planning doc as if they were permanent. What caveats should I add?**

Add two. The first concerns time: Anthropic's measured cost and score figures reflect list prices at the moment of measurement, and they will drift as models and prices change. The second concerns your workload. Three of its properties move the numbers: the escalation rate, how cleanly the tasks split into parts, and how long the transcripts run.

The measurement method stays the same even as the figures shift. Pull tasks from your production logs, score them with outcome checks, record cost per task, and baseline the Claude model tiers across effort levels. Those results describe your own traffic and belong in the plan.